`footer:close` is a Claude Code keybinding action in the `Footer` context, the context for footer indicator navigation. Its default key is `x`. The result depends on the state of the selected item: the action stops the selected agent or workflow, and if that agent or workflow is no longer running, it dismisses the item's row instead.